A brand strategist is deciding between two outdoor gear websites for a partnership. What he needs to know is who visits each site, what those people are interested in, where they are, and whether both sites draw the same crowd.

Six tools in the Similarweb plugin for Claude concern audiences. Its Claude marketplace listing names them:

```
get-websites-audience-interests-agg
get-websites-audience-overlap-agg
get-websites-deduplicated-audience
get-websites-demographics-agg
get-websites-traffic-by-demographics-agg
get-websites-geography-agg
```

The names line up with his questions. Interests appear in the first, overlap in the second, and geography in the last. Two tools mention demographics, one of them tied to traffic, and get-websites-deduplicated-audience is the only one of the six without the -agg ending. Exploring audience demographics is one of the uses the listing describes, done through simple prompts.